`pip install anthropic streamlit python-dotenv` is the single command that installs every Python package needed to follow Anthropic's guide to building a customer support chatbot with Claude:

```bash
pip install anthropic streamlit python-dotenv
```

The project requires Python 3.10 or later. It also requires a Claude API key, which the developer sets as the `ANTHROPIC_API_KEY` environment variable. With the interpreter, the three packages and the key in place, the prerequisites are met.